**Q: The Claude pane in Outlook won't load. All I get is "Claude couldn't load Office's add-in library". Is this something I can fix or is it an IT thing?**

It is probably one for IT. That message in Claude for Outlook suggests that your network may be blocking this address:

```
appsforoffice.microsoft.com
```

Send the address to your IT administrator and ask them to allow it. Once they have done so, reopen the Claude pane.

A pane that simply stays blank is a different case. If that happens, check that your Outlook is a supported version, because Outlook 2016 and 2019 perpetual or volume-licensed editions are not supported.